**I'm not a developer. If I open one of the plugins in anthropics/knowledge-work-plugins, it's just text files with nothing to compile, correct?**

Correct. Every component is file-based markdown and JSON, with no code, no infrastructure and no build steps. All plugins in the repository follow the same structure:

```
plugin-name/
├── .claude-plugin/plugin.json   # Manifest
├── .mcp.json                    # Tool connections
├── commands/                    # Slash commands you invoke explicitly
└── skills/                      # Domain knowledge Claude draws on automatically
```

The manifest is `.claude-plugin/plugin.json`, tool connections go in `.mcp.json`, slash commands you invoke explicitly live in `commands/`, and `skills/` holds domain knowledge that Claude uses automatically.